When a billing service issues a new API key, the Claude Tag Bundle that lets Claude call it from Slack needs that key. Send the full set of headers that the credential requires, with the new value in place, under `"type": "bearer"`. In Python, the call is the credentials `update` method of the Claude Tag API (beta, Claude Enterprise only):

```python
client = anthropic.Anthropic()
secret = os.environ["NEW_BILLING_API_KEY"]

credential = client.beta.organization.claude_tag.bundles.credentials.update(
    "apc_01SvpyRQK3nN6eH9uhRA7n1q",
    bundle_id="capp_011CZkZjLP1cWxj5EtMmdgbq",
    auth={
        "type": "bearer",
        "headers": [{"name": "Authorization", "value": f"Bearer {secret}"}],
    },
)
print(credential.id)
```